A 3D-printing bureau is designing an agent that writes and runs scripts to repair customers' model files. One partner wants no servers to look after. The other points to idle machines in the workshop and would like the scripts to execute there. Both agree they don't want to write the agent's control code.

The place where such scripts run is the sandbox, and Claude Managed Agents offers two forms of it: a Linux container hosted by Anthropic, or a self-hosted sandbox. The first satisfies the partner who wants no servers, and the second is the option for the partner who wants to do the hosting. The bureau can choose Claude Managed Agents, where Anthropic runs the tool loop, and settle the hosting argument separately. On the Messages API, the developer brings their own sandbox and also writes the tool loop.